**Reference: reading error codes from a Zoom Scribe integration**

Each code below points to a different layer of an app built on Zoom AI Services Scribe. The interpretations come from the Scribe troubleshooting guide in the partner-built Zoom plugin of the anthropics/knowledge-work-plugins repository. Fast mode is Scribe's synchronous transcription mode.

**`{"code":124,"message":"Invalid Access token"}`**
Treat this API response as a real upstream auth failure rather than a transport problem. For authentication failures, the checks are the `iss` value, the `exp` window and the credential labels currently shown in the portal.

**`413 Request Entity Too Large`**
In fast mode, a reverse proxy probably rejected the upload, so the request never reached the app. When nginx sits in front, `client_max_body_size` should be raised to match or exceed the server-side upload limit.

**`504 Gateway time-out`**
Here the request likely did reach the backend, but synchronous processing outlasted the edge/proxy path. A valid request path and a healthy backend do not prevent a public HTTPS timeout. The guide's observed hosted sample timings were:

| MP4 size | Time |
|---|---|
| ~17.2 MB | ~26s |
| ~38.6 MB | ~26-37s |
| ~59.2 MB | ~32-34s backend completion, but some browser requests still timed out first |

**`499` in nginx access logs**
If app logs later show `zoom_request_finished status: 200`, the transcription succeeded and only the browser-side request path was lost. Telling whether the origin completed while the browser or edge timed out is the purpose of the request-level logging that the guide recommends: file name, file size, mime type, upstream elapsed time, and response payload size and top-level keys.